A campsite-booking service's administrator spots a typo in the instructions of a colleague's morning agent. He plans to correct it himself and trigger a quick test run.

His role doesn't stretch that far. The agent is a scheduled deployment (an agent run at set times) on a self-hosted Claude Managed Agents server, where the permissions split like this:

| Action | Who can do it |
| --- | --- |
| Update, unpause, or run manually | Only the creator |
| Read, pause, or archive anyone's deployment | An administrator |

He can read the deployment, and he can pause it so that the typo doesn't go out tomorrow. The edit and the test run have to come from the colleague who created it. So does the unpause, which is worth remembering before he pauses: he won't be able to resume the schedule himself.